`reason`, found on each entry of the Claude Messages API's `input_transformations` array (beta header `thinking-binding-controls-2026-08-01`), separates three causes of a failed thinking block:

- `prefix_binding_mismatch`: the history you sent has changed since the block was produced.
- `model_binding_mismatch`: the conversation now runs on a model that cannot read the block, which is not a bug in your code.
- `organization_binding_mismatch`: another account sent a block from Claude Fable 5.2, Claude Mythos 5.2, Opus 5.6, Sonnet 5.5+ or Claude Haiku 5.5.